# Annotated table: three output caps, two Claude models

`max_tokens` limits one response. Anthropic tested three values on an internal repository-task benchmark, with one attempt per task and each model at its default effort on the Messages API. Costs are in USD per solved task, at list prices.

| Model | `max_tokens` | Ended by cap | Solved | Cost |
| --- | --- | --- | --- | --- |
| Claude Opus 5.5 | 16,384 | 25% | 57.6% | $5.38 |
| Claude Opus 5.5 | 64,000 | 0% | 75.6% | $5.38 |
| Claude Opus 5.5 | 128,000 | 0% | 68.9% | $5.94 |
| Claude Fable 5.2 | 16,384 | 85% | 20.3% | $27.96 |
| Claude Fable 5.2 | 64,000 | 2% | 77.4% | $24.42 |
| Claude Fable 5.2 | 128,000 | 0% | 78.2% | $24.52 |

**Note a.** Read down within one model only. Opus 5.5 and Fable 5.2 were measured in separate runs.

**Note b.** The 16,384 cap saved nothing per solved task. Opus 5.5 cost the same there as at 64,000 while solving 18 points fewer tasks, and Fable 5.2 cost more.

**Note c.** Opus 5.5's drop from 75.6% to 68.9% is not an effect of the cap, since neither 64,000 nor 128,000 cut off any attempt. The 16,384 rows average two runs; every other row is a single run.

**Note d.** The "ended by cap" column describes failures. Handle a response that ends with `stop_reason: max_tokens` as one, and do not count on retries to recover it. Repeated at the same cap, most such attempts fail again; repeated at a higher cap, they add the wasted first attempt to the bill.